**For the sidebar colors on my Zoom Team Chat bot's cards, I assume red is meant for errors and green for success. Is that the convention, and which hex codes?**

That's right. The message card reference in the Zoom plugin (anthropics/knowledge-work-plugins repository) recommends semantic colors, meaning that each color signals something: green `#10b981` for success, red `#ef4444` for errors or destructive actions, blue `#3b82f6` for info, and orange `#f59e0b` for warnings. It advises against random colors that carry no meaning. A `section` component takes the hex value in `sidebar_color`, as in this error notice:

```javascript
{
  "type": "section",
  "sidebar_color": "#ef4444",
  "sections": [
    { "type": "message", "text": "Database connection failed" }
  ]
}
```